**The four MongoDB retrieval builders and how to adapt them**

`build_vector_pipeline`, `build_lexical_pipeline`, `build_rank_fusion_pipeline` and `build_graph_pipeline` are generic Python builders from the Claude Cookbook's MongoDB Atlas example for Claude Managed Agents, and each can move to another domain. For vector search, embed text with any model and point the builder at your field. For full-text search, set the searchable paths. For graphs, change `connectFromField` and `connectToField` to your relationship, such as citations, org charts or supply chains. For hybrid search, which needs MongoDB 8.0+, tune the `$rankFusion` input weights by adding this entry, with a weight in place of each `w`:

```python
"combination": {"weights": {"vector": w, "lexical": w}}
```